**Narrowing a Claude Platform rate limit report**

*Need rate limits for one workspace only, not the whole org. And can I filter the result?*

Both are possible with Claude Platform's Rate Limits API. It provides report endpoints at two levels: one gives the rate limits of the organization, and another gives those of a workspace, which is the level you want. The report endpoints take filters as well, so a request can ask for a narrower report. You will find the endpoints and the available filters at `https://platform.claude.com/docs/en/manage-claude/rate-limits-api.md`. That page is separate from `https://platform.claude.com/docs/en/api/rate-limits.md`, which lists the current rate limits by tier and model.